**related-skills-surfacer: the strong-match threshold**

The related-skills-surfacer skill, which suggests community legal skills from within the legal-builder-hub plugin of Anthropic's claude-for-legal repository, sets a threshold on what gets shown. It tells Claude: "Only surface if the match is strong. Weak matches are noise. Better to surface nothing than to annoy." When no registry skill matches the user's task strongly, the instruction is to stay silent. There is no output at all, and Claude is told not to announce "I found nothing."